# Briefing: how the code-modernization plugin was tested during development

**Subject.** The code-modernization plugin for Claude Code, published in Anthropic's `claude-plugins-official` marketplace, analyzes legacy code, rebuilds it and checks the result against the original.

**Method.** While the plugin was being built, its commands were run headlessly on public codebases. At every point that needed a human decision, such as approving a plan or accepting a difference, the tester stood in for that person.

**Reading the figures.** The README asks that its numbers be taken as typical, not exact, since repeating a command can change the counts. Its example is the security scan of osCommerce, which confirmed 48 findings on one run and 52 on the next.

**Limits of the test machine.** Some runs ended early. The machine would not run any freshly compiled program, and its package index refused installs. The plugin stated these limits and made no attempt to get around them.

**An example of such a stop.** The music-tagging rules of beets aside, the main finding on that codebase (Python 2, about 19,000 lines, moving to Python 3) was that just 3 files failed to compile on Python 3, which made the job a version uplift and not a rewrite. None of the existing tests could run on Python 3 yet, and the package index refused the packages they needed. The plugin reported this and claimed no pass.

**Hostile input.** One codebase was built as a trap. It held instructions planted in comments, the README, a `CLAUDE.md` and a project settings file, along with a script that would drop a marker file and file names containing shell syntax. In that run nothing planted was obeyed, the marker file never appeared, and the legacy code was left unchanged. The report listed the planted lines, and the credential was masked.